Sessions behind a Claude apps gateway carry one more field in their attribution block as of Claude Code 2.1.299. The block as a whole can be removed. For the Code tab in Claude Desktop, the removal is configured on the gateway itself, inside the `env` of its `code` policy, an option that the same version introduced. The setting to use is `CLAUDE_CODE_ATTRIBUTION_HEADER=0`.